**Why a real bug fix lost the verdict in the toml migration**

A migration accepted by behavioral comparison with the original cannot tell an early fix from a translation error. On that ground the scratch TypeScript port of toml 0.10.2 (Translation B) lost, although its `escapeString` wrote valid TOML for embedded control characters. The rulebook port (Translation A), lacking a rule for `%r`, invented `_repr` and matched Python, which loses the escape backslash:

```
_dump_str('a\x01b')  →  "ax01b"
```

B's fix was acknowledged as real, to ship after parity as a flagged patch under Amendment 1. The ruling, "rulebook right" on posture, comes from the run1-toml difference report in Anthropic's `code-migration-kit-with-claude-code` repository.